**I spotted a confusing paragraph in the Anthropic Python SDK docs. Where do those docs actually live, and how do I get it fixed?**

The documentation for the Anthropic SDK for Python lives at platform.claude.com/docs/en/api/sdks/python. That is the location given in the CONTRIBUTING.md file of the GitHub repository anthropics/anthropic-sdk-python. The same file describes how to propose an improvement: to suggest changes to the documentation, you open an issue. For your confusing paragraph, that means filing an issue describing the passage and the change you would like to see.